**Long replies from my Claude Code Discord bot get chopped mid-paragraph. What controls the size and the cut point?**

Two settings in the Discord plugin handle this. `textChunkLimit` is the threshold at which a long reply is split. Its hard ceiling is 2000 characters, because Discord rejects any message longer than that. `chunkMode` picks the strategy for the split: `length` cuts exactly at the limit, while `newline` prefers paragraph boundaries. For your problem, switch to `newline`:

```
/discord:access set chunkMode newline
/discord:access set textChunkLimit 2000
```

Both keys use the `/discord:access set <key> <value>` command and are stored in `~/.claude/channels/discord/access.json`.